**Web search and the single request**

The web search tool in the Messages API usually completes its work within one request. The developer's code sends the request, Claude does all of its searching during it, and the finished answer comes back in the response. There is an exception that code has to allow for: the API can pause a long-running turn. In that case the response has a `stop_reason` of `pause_turn`, and the turn has to be continued to reach the finished answer.

```json
"stop_reason": "pause_turn"
```